**Risk register for a shell driven by Claude's bash tool**

Scope: a Python application runs the commands that Claude requests through the bash tool (`bash_20250124`) in one persistent bash process, started as follows.

```python
keys = ["ANTHROPIC_API_KEY", "ANTHROPIC_AUTH_TOKEN", "ANTHROPIC_IDENTITY_TOKEN"]
unset = [arg for key in keys for arg in ("-u", key)]
process = subprocess.Popen(
    ["/usr/bin/env", *unset, "/bin/bash"],
    stdin=subprocess.PIPE,
    stdout=subprocess.PIPE,
    stderr=subprocess.STDOUT,
    start_new_session=True,
    text=True,
)
```

**R1. Commands inherit the application's credentials.** The launch line counters this by having `/usr/bin/env` unset the API key and both tokens before bash starts.

**R2. A command hangs.** The application should enforce a timeout, kill the shell along with every process it started, and then restart the session. `start_new_session=True` prepares for this by putting the shell in its own process group, though the timeout itself still has to be written.

**R3. Error text loses its position.** With `stderr=subprocess.STDOUT`, errors are interleaved with normal output in the order they occurred.

**R4. An unwanted command slips past filtering.** An allowlist of permitted commands is the better filter, as a blocklist cannot stop a command nobody anticipated. Some risk remains, because such a check is a tripwire for obvious mistakes.

**R5. The filter is both too tight and too loose.** A validator that tokenizes the command and refuses operators written as separate words will turn away spaced `&&`, pipes and redirection, all of which ordinary bash tool workflows use. The same validator overlooks an operator attached to a word. The application's owners must settle which commands and operators are allowed.

**Primary control for R4 and R5:** the entire session runs inside a container or a virtual machine.